**Withheld advice shows up as placeholders in two places**

Some advisor models have output that Anthropic's policy keeps from the developer. In a Claude Managed Agents session (a beta, `managed-agents-2026-04-01`), where the advisor is a more capable model consulted during a turn, that withholding is visible at two points. One is the delivery event that returns the guidance. The other is the set of `agent.message` events on the advisor's own thread, so reading that thread does not reveal the text either. Both hold placeholders, and the delivery event's blocks look like this:

```json
[{"type": "redacted"}]
```